Claude Cowork stays in use after the campaign is over in Claude Academy's nonprofit year-end campaign example. At that point the operations lead gets a short board deck, a brief presentation for the organization's board. The deck is built from the campaign's results, and it is the last piece of work that the example describes.